**Rust's `error_code()` compared with error text in other SDKs**

`error_code()`, called on the API error in the Anthropic Rust SDK, gives the code for a refused Admin API request in Enterprise Frontier Safeguards (EFS, beta) customer-owned storage. Rust needs it because its error text omits the response body. In the Python, TypeScript, C#, Go, Java, PHP and Ruby SDKs, the error's text contains the entire body, and you look for `error.details.error_code` in it. The Rust SDK's Admin API methods are turned on with:

```
cargo add anthropic --features admin
```